**Where personal data sits in the Claude apps gateway's Postgres database**

Emails, display names, and identity provider (IdP) groups are PII that the Claude apps gateway retains for 90 days by default, a period set by `admin.identity_retention_days`. The last-seen email, display name, and groups of a principal (for example, a signed-in developer) are kept for that long since the principal's last activity, in `principal_emails`. From gateway v2.1.317, a record per UTC day of the groups found in each principal's tokens is also kept, counted from the row's day, in `principal_groups`.